# The client name `Claude Code (plugin:<plugin-name>:<server-name>)`

This is the client name to allow when the authorization server for a plugin's MCP server restricts client names, for sign-ins outside Code in Claude Desktop on 3P:

```
Claude Code (plugin:<plugin-name>:<server-name>)
```

The plugin name comes from `plugin.json`, and the server name comes from `.mcp.json`. A client is registered at each user's first sign-in on a device and again at a sign-in after **Disconnect**. Administrators should check for caps on registrations, such as an hourly limit per network address.